**Print-ready files produced by Claude**

An 18" × 24" flyer PDF in CMYK color at 300 DPI, a 3.5" × 2" business card PDF with crop marks and 1/8" bleeds, and a high-resolution QR code saved as a PNG make up one set of outputs from Claude. Both PDFs are ready for printing. This set is the result shown in the Claude Academy example titled "Create brand assets".